Kenji's retail company reaches Claude through Amazon Web Services. He needs to edit an environment, but the snippet a friend sent him targets `api.anthropic.com` with an Anthropic API key, and what he holds are AWS credentials.

On Claude Platform on AWS, the beta Update Environment method has a regional URL, and curl signs the request with AWS credentials:

```bash
curl https://aws-external-anthropic.$AWS_REGION.api.aws/v1/environments/$ENVIRONMENT_ID \
    -H 'Content-Type: application/json' \
    -H 'anthropic-version: 2026-10-21' \
    -H 'anthropic-beta: managed-agents-2026-04-01' \
    --aws-sigv4 "aws:amz:$AWS_REGION:aws-external-anthropic" \
    --user "$AWS_ACCESS_KEY_ID:$AWS_SECRET_ACCESS_KEY" \
    -H "x-amz-security-token: $AWS_SESSION_TOKEN" \
    -H "anthropic-workspace-id: $ANTHROPIC_AWS_WORKSPACE_ID" \
    -d '{"description": "Python environment with data-analysis packages."}'
```

The `--aws-sigv4` option names the region and `aws-external-anthropic`, and `--user` supplies the access key ID and secret. His session token goes in `x-amz-security-token` and his workspace in `anthropic-workspace-id`.